A job-interview practice app runs one continuous session per candidate. The agent begins as a recruiter doing a phone screen. Later it has to become a technical interviewer, shorten its hints, and work from a job posting that the app fetches only when the candidate pastes a link. The developer would rather not start a new session for each change.

These are the three example cases for the `system.message` event in Claude Managed Agents (beta): a different persona, revised constraints, and context fetched at runtime. Send the event whenever the agent needs updated system-level guidance mid-session. The guidance holds for the accompanying turn and every later one.

The agent's primary model must support mid-conversation system messages, or the API rejects the event. In Python, the event goes in the `events` list of `client.beta.sessions.events.send`, with `"type": "system.message"` and text items in `content`.